**Q: If I ask for help streaming a reply in my Python project, how much of the `claude-api` skill does Claude read?**

Only the relevant part. The `claude-api` Agent Skill relies on progressive disclosure, which means Claude pulls in documentation as the work requires it and doesn't load the whole skill up front. That keeps context use efficient.

Three things decide what gets loaded:

- the language of your project
- the surface you're building on: the Messages API or Claude Managed Agents (beta)
- the specific task, such as tool use, streaming or batches

For a Python app streaming from the Messages API, Claude loads the Python material for that surface and the streaming guidance.